**Approximate numbers in `/context` on a gateway**

*Q: Is the token counting endpoint required? We skipped it on our gateway and Claude Code hasn't complained.*

Claude Code won't raise an error without it. Token counting involves no beta pairing and relies on the `count_tokens` endpoint. When the gateway lacks that endpoint, Claude Code estimates from character counts, so the figures in `/context` are approximations. There is a cost caveat for the Claude apps gateway, Anthropic's self-hosted gateway: there Claude Code can obtain the count by sending a billed request instead of estimating. If developers need exact token counts, expose the endpoint, which is `/v1/messages/count_tokens` in the Anthropic Messages format.